**Q: We're on Claude Enterprise. Is there an API call that shows how much the whole company has been using Claude over a stretch of days?**

Yes. The Claude API has an endpoint called Get Activity Summaries, at `GET /v1/organizations/analytics/summaries`. It returns organization-wide activity summaries for a date range that you choose.

Two conditions apply. Your organization must be on a Claude Enterprise plan, and the API key you send must carry the `read:analytics` scope. Since you already have the Enterprise plan, the remaining step is to use a key with that scope. You then pass a `starting_date` query parameter to say where the range begins.